On a freshly imaged workstation, a platform engineer named Chidi wants Claude Code to pull the team's plugin catalog from the company git server using an SSH key. She has never connected to that server from this machine, and her key asks for a passphrase every time.

Both points stand in the way. Claude Code never prompts while cloning a private marketplace, a plugin catalog in a repository that needs credentials, so SSH has two requirements. The host has to be in her `known_hosts` file already, and the key has to work without a passphrase prompt. With those met, she passes the address in `git@host:path` form to `/plugin marketplace add` or `claude plugin marketplace add`.

A custom SSH program is respected: if her git setup names one in `GIT_SSH_COMMAND`, `GIT_SSH`, or git config's `core.sshCommand`, Claude Code runs that program.